A cloud Cowork session is searchable by title alone in a Claude Enterprise organization that has a customer-managed encryption key (CMEK). Sessions of this kind aren't indexed, so search has none of their content to match against. For example, a session titled "Vendor comparison" can be found with words from that title, while a vendor name that appears only within the session produces no match for it. Cloud runs of scheduled tasks fall under the same limit.